**Q: So in the riv2025-long-horizon-coding-agent-demo, a 🚀 reaction only counts if the right person adds it?**

Yes. In this archived re:Invent 2025 demo, a GitHub issue represents a build request for the autonomous coding agent, and it becomes eligible only when it has a 🚀 reaction from an authorized approver. A rocket from anyone else does not meet that condition.

Progress is then visible on the issue itself, which is tracked through four states in order. It starts open, receives the `agent-building` label, later receives the `agent-complete` label, and is finally closed.